Cloud environments are the place to run a Managed Agents session with a memory store on Claude Platform on AWS, the Anthropic-operated service reached through AWS infrastructure. Memory stores attach there as usual. The other environment type, self-hosted, does not allow them on this platform: a session on a self-hosted environment that tries to attach a memory store is rejected when the session is created.